An existing customer who drops out of the latest listing doesn't lose eligibility for Enterprise Frontier Safeguards (EFS) for that reason. What counts is being eligible at the time the platform began serving them with EFS, unless Anthropic says something different. Customers still waiting to be marked as eligible are treated differently. For them, the platform looks for an updated version and consults the most recent EFS eligibility list.